The system prompt and the scenario list are the two prompting techniques that Anthropic gives for keeping Claude in character in role-based applications. They do different jobs. The system prompt defines the role and personality, which establishes who Claude is and provides a foundation for consistent responses. The scenario list sets common situations beside their expected responses, which demonstrates how that character acts when circumstances vary. Anthropic's AcmeBot enterprise chatbot example applies both in one prompt.